**Controlling how much Claude reasons**

A physics teacher turned app developer, Rafael sends Claude everything from quick unit conversions to multi-step mechanics problems. He has been adding "think hard" to some prompts by hand and wants a real setting instead.

The Claude API's optional `thinking` parameter, which `POST /v1/messages/count_tokens` accepts in its body, configures Claude's thinking. With adaptive thinking, Claude decides when and how much to think:

```json
"thinking": {"type": "adaptive"}
```

With manual extended thinking, Rafael sets a `budget_tokens` of at least 1,024:

```json
"thinking": {"type": "enabled", "budget_tokens": 2048}
```

Thinking tokens count toward the `max_tokens` limit, so that limit needs room for them. Which `type` values are accepted depends on the model, and so does what happens when `thinking` is omitted. Rafael checks the behavior of his particular model before picking either form.